The owner of a small online tea shop is following a tutorial with her nephew, who codes a little. They have reached a line in a settings file asking for a key to use Claude, and neither of them has one.

For the Claude Customer Support Agent, a quickstart in Anthropic's anthropics/claude-quickstarts repository, the Claude API key comes from the console at console.anthropic.com. The README gives four steps: visit console.anthropic.com, sign up or log in to an account, click "Get API keys", then copy the key and paste it into the `.env.local` file in the project's root directory. It replaces the placeholder on this line:

```
ANTHROPIC_API_KEY=your_anthropic_api_key
```

The app needs this key because its chat runs on Claude. The README also advises keeping keys secure and never sharing them publicly.